**The `managed-agent-cookbooks/kyc-screener` directory**

`managed-agent-cookbooks/kyc-screener` is the directory in Anthropic's `anthropics/financial-services` repository that holds the KYC Screener managed-agent template. It serves as the Managed Agent cookbook for `POST /v1/agents`. The agent it describes, which parses onboarding documents and screens for sanctions and PEP matches, shares the same source as the `kyc-screener` Cowork plugin.